Letting Claude Code users pick any mod (a plugin whose code runs inside Claude Code) while the organization's own mod checks the rest takes two steps in managed settings: install that mod, then name it together with the built-in guard, `sec-default@builtin`, in the `prependPlugins` list. Limiting users to approved marketplaces outside claude.ai is a different policy with three parts. Plugins synced from claude.ai have to be stopped, the marketplace allowlist has to omit `skills-dir`, and `disableSideloadFlags` has to be `true`.